**Q: How does the supplier-caused flag in claude-for-manufacturing record whether a problem has happened before?**

It uses the `recurrence` field in the evidence block of the flag, the payload that `root-cause-capa` emits and `supplier-quote-request` consumes in Anthropic's claude-for-manufacturing plugin. The field is an enum with four values:

- `first_occurrence`
- `recurrence_prior_capa_held`
- `recurrence_prior_capa_failed`
- `no_searchable_history`

CAPA stands for corrective and preventive action, and the two middle values distinguish a recurrence where the prior CAPA held from one where it failed. Having no searchable history gets its own value, separate from a first occurrence. The contract marks `recurrence` as "Degrades", so it is not among the fields listed as required.